`isDesktopExtensionEnabled`, `isDesktopExtensionDirectoryEnabled` and `isDesktopExtensionSignatureRequired` are Claude Desktop device keys, settings that a device management tool installs on a computer. They affect whether members can install a desktop extension (a local MCP server) that their Team or Enterprise organization uploads. Neither of the first two keys may be set to `false` if members are to install it. If `isDesktopExtensionSignatureRequired` is `true`, the uploaded extension has to be signed.